Suppose a folder on a Claude Code self-hosted runner is a link that points to your repository clone, and sessions won't start. The flag for naming that clone is `--repository-folder`. The failure message to watch for reads `This runner couldn’t use a folder on its machine`, and the `[runner:error]` lines in the runner's log are what to check when it shows up. Self-hosted runners belong to self-hosted environments, in public beta for Team and Enterprise plans.